**Q: I built a skill that emails customers. Can my staff use it too, and is there anything to watch for?**

Sharing is the final step of the `build-agent` skill in Anthropic's Small Business plugin, and it happens with approval. Claude is told to offer to share the new skill with the team and to state what that means: who gets it, what data it can reach and what it can do unattended. It must be specific about the risk when a skill sends, spends or writes. `build-agent` calls a skill that emails customers, running for someone who did not build it and does not know its assumptions, a real hazard. It therefore recommends draft-only for shared skills that send anything.